The Livestorm plugin's tool list on the Claude marketplace includes eight entries for users, the organization, webhooks and jobs:

```
livestorm_create_user
livestorm_delete_user
livestorm_get_current_user
livestorm_get_organization
livestorm_create_webhook
livestorm_delete_webhook
livestorm_get_job
livestorm_list_job_tasks
```

Three of these names refer to users, one to the organization, two to webhooks and two to jobs.